**Q: Our key can read several organizations, but I only want the projects from one of them. I have a UUID for it, not an `org_` ID. Will that work?**

It will. The Compliance API's List projects endpoint, `GET /v1/compliance/apps/projects`, has an optional `organization_ids[]` query parameter, an array of strings that filters the results by organization. It accepts either form of identifier: an `org_...` ID such as `org_abc123`, or an organization UUID such as `abc12345-6789-0abc-def0-123456789abc`. Because the parameter is an array, you can name more than one organization in a request.

If you lack the identifier for an organization, enumerate the IDs by calling `GET /v1/compliance/organizations`, then pass the ones you want in `organization_ids[]`.